Checking whether an explanation actually sank in is possible without leaving the chat. A learner who has explored Claude's orbit animation can write "Quiz me on what this animation shows." Claude poses questions using the three panels already on display, the learner responds, and Claude reports which answers were correct. The quiz is built from the inline visual, the interactive diagram Claude drew within its reply.